An AI coding agent that needs to create a Quarkus application, manage one, or interact with one can do so through an MCP server built for that job. Quarkus itself made this server, and it appears among the plugins in the Claude marketplace under the name Quarkus Agent.